**The `INVALID_JSON` error result**

`INVALID_JSON` is the key used to wrap bad tool input when returning it to Claude as an error `tool_result`, so Claude can retry. Use it when input streamed with `eager_input_streaming` fails validation and the client still holds the `tool_use` block: a manual loop after `finalMessage()` (TypeScript) or `get_final_message()` (Python), or raw SSE. Do not run the tool.

```json
{
  "type": "tool_result",
  "tool_use_id": "toolu_01...",
  "is_error": true,
  "content": "{\"INVALID_JSON\": \"<the unparseable input you received>\"}"
}
```

Build the wrapper with a JSON library, not string concatenation, so quotes in the bad input are escaped.